The MCP Antitrust Policy exists to avoid antitrust risks while the Model Context Protocol open source project carries out its mission, which the policy calls pro-competitive. It describes that mission as developing a universal standard for model-to-world interactions. This includes enabling large language models (LLMs) and agents to connect with external data sources and tools and to make use of them.